Lena builds a Claude Code plugin for her company's build pipeline. Its setup notes ask every user to start a background watcher by hand at the beginning of each session, and half the team forgets to do it.

Claude Code 2.1.105 (April 13, 2026) added background monitor support for plugins, which moved this job into the plugin itself. A plugin declared its monitors through a `monitors` key in its manifest, the file that describes the plugin. The key belonged at the top level of the manifest.

Monitors declared this way auto-armed, meaning they were activated without a manual step. That happened at one of two moments: at session start, or on skill invoke, when a skill was called. Lena could drop the manual instruction from her notes, provided her teammates ran version 2.1.105 or later.